Between client meetings, site visits and a full calendar, Tomás, a commercial property manager, rarely remembers to open an AI assistant and type a question. He wonders whether any tool reverses the order, so that the assistant makes the first move.

Claude Duet is the Anthropic product described in those terms. It is an app for busy professionals, and in it Claude acts as a proactive agent for work. Proactive here means that Claude comes to the user first, which matches what Tomás is asking for, since his difficulty is starting the exchange himself. Anthropic presents the app under the title "Meet Claude Duet: Your Proactive Agent for Work" and with the line "Work has a new rhythm."